Look at an existing MCP tunnel's page in claude.ai ahead of any Claude Enterprise certificate authority (CA) replacement. A missing **Connect tokens** section is one sign to watch for, and a **Beta token** or a **Beta** badge is another. Any single sign identifies a research preview tunnel, for which the guidance on upgrading from research preview comes before the replacement work.